**The stream just ended, with no exception and the turn unfinished**

*My `async for` over a Claude Managed Agents (beta) session stream exited quietly in Python. What now?*

Reconnect. Anthropic's reference custom tool loop (Python 3.11+, `anthropic` 2.19.0+) pauses for 1 second and reopens the stream when it ends early. It does the same after a retryable `APIError`: 408, 409, 429, 5xx, no status, or status 200, which comes from an error event inside the stream. Other 4xx errors are raised. This is the tail of its `while True` block, after the `try` that reads the stream:

```python
    except APIError as error:
        status = getattr(error, "status_code", None) or 500
        if 400 <= status < 500 and status not in (408, 409, 429):
            raise
    await asyncio.sleep(1)
for task in tasks.values():
    task.cancel()
```

Once the loop finishes, the last two lines cancel any prompts and tool runs left in its `asyncio.TaskGroup`.